**How to set up a screen share delegate for the Zoom Video SDK on Windows**

These steps follow `ScreenShareManager`, the complete C++ example in the screen share subscription guide of the partner-built Zoom plugin, found in Anthropic's knowledge-work-plugins repository. The class handles Canvas API share subscriptions from start to cleanup. With the Canvas API, the SDK draws the shared screen into a window that the app provides.

1. Include `windows.h`, `zoom_video_sdk_api.h`, `zoom_video_sdk_interface.h` and `zoom_video_sdk_delegate_interface.h`, then add the `USING_ZOOM_VIDEO_SDK_NAMESPACE` macro.

2. Derive the class from `IZoomVideoSDKDelegate` and give its constructor the SDK pointer and the share window:

```cpp
ScreenShareManager(IZoomVideoSDK* sdk, HWND shareWindow)
    : sdk_(sdk), mainShareWindow_(shareWindow) {}
```

3. Override `onUserShareStatusChanged`, whose parameters are an `IZoomVideoSDKShareHelper*`, an `IZoomVideoSDKUser*` and an `IZoomVideoSDKShareAction*`, the last being the object for one share stream. Guard against nulls and read the state from the share action:

```cpp
if (!pShareAction || !pUser) return;

ZoomVideoSDKShareStatus status = pShareAction->getShareStatus();
ZoomVideoSDKShareType type = pShareAction->getShareType();
```

4. Switch on the status and route `ZoomVideoSDKShareStatus_Start`, `_Resume`, `_Pause` and `_Stop` to their own handlers. The example names them `HandleShareStart`, `HandleShareResume`, `HandleSharePause` and `HandleShareStop`.

5. Release everything when the session ends. The example's `CleanupAllShares()` calls `unSubscribeWithView` on each subscribed share canvas and then empties the tracking list:

```cpp
void onSessionLeave() override { CleanupAllShares(); }
```

6. Implement the rest of the interface, since all required callbacks must be present. Unused ones can have empty bodies, as `onSessionJoin`, `onError`, `onUserJoin`, `onUserLeave`, `onUserVideoStatusChanged` and `onUserAudioStatusChanged` do in the example.

```cpp
void onSessionJoin() override {}
void onError(ZoomVideoSDKErrors errorCode) override {}
```